**Q: I attached a Claude Tag Bundle to Slack through the API. How do I look up just that one attachment?**

Use Get Bundle Target, a beta Claude Tag endpoint of the Claude API. The attachment you mean is called a Bundle Target, and this call fetches exactly one of them:

```
GET /v1/organizations/claude_tag/bundles/{bundle_id}/targets/{target_id}
```

The path takes two identifiers: `bundle_id` for the Bundle, which begins with `capp_`, and `target_id` for the Bundle Target, which begins with `btgt_`. Both have to match up, because the request returns 404 if the target belongs to a different Bundle or has been detached.